Looking back over a full year, a developer at an interior-design marketplace charts Claude spend per project. The early months are almost entirely unassigned, and a few recent sessions that clearly sit in a project also contribute to the unassigned line.

Both symptoms can come from timing. The chart draws on a Usage and Cost Analytics API report grouped by project and project tag, a beta feature with the header `analytics-usage-cost-2026-08-24`. Its rows with no project ID hold most usage from before reporting by project was available to the organization, which fits the early months.

The same rows hold some usage that had no project assigned when it occurred, even though its session has a project. Such rows are expected and carry no tag value either, so the chart should show them as their own category.